**Q: `claude --continue`: does it keep my permission mode?**

Usually, yes. Three terminal forms of resuming in Claude Code restore the permission mode the session was in, provided you don't add `-p`: `claude --continue`, `claude --resume <session-id>`, and `claude --resume <name>` where the name matches a single session.

Sessions that ended in four modes have exceptions. `bypassPermissions` isn't restored. `plan` isn't restored with `--fork-session`, when a deny rule removes `ExitPlanMode`, or when `permissions.denyInsteadOfPrompting` is on. `auto` returns only if your account still meets the auto mode requirements. Manual stays Manual when a new session would start in auto mode from the built-in default, but a settings-file `defaultMode` that takes effect replaces it.

To override the restored mode, pass `--permission-mode` or `--dangerously-skip-permissions`.